Model improvement privacy settings are available to users of the Claude Free, Pro and Max plans, and those users are able to change them. The steps are explained in an article titled "How do I change my model improvement privacy settings?" It belongs to the Consumers collection of the Anthropic Privacy Center, found at privacy.claude.com.